The example driver of the Browser Toolset Quickstart (anthropics/claude-quickstarts) implements five tools. `navigate` goes to a URL and returns once the document is parsed. `read_page` lists headings, links, buttons and form controls, each with a `ref_N` reference. `left_click` clicks by ref or by coordinate. `get_page_text` and `wait` complete the set, and the driver also gives the `browser_state` report of its one tab. The Anthropic SDK supplies the tool schemas, the URL checks that wrap the developer's policy, the refusal of unimplemented tools, and the tool runner.